A commercial print shop runs its prepress-checking agent on servers in the back office. The developer plans to hand each job two things at startup: lasting notes about press quirks and an uploaded file of colour profiles.

Only the first can be a session resource. Claude Managed Agents sessions on self-hosted environments accept `memory_store` resources and no other type. A memory store (beta) is a set of text documents that persists across sessions, and attaching it looks the same as in the cloud. In Python:

```python
session = client.beta.sessions.create(
    agent=agent.id,
    environment_id=environment.id,
    resources=[{"type": "memory_store", "memory_store_id": store.id}],
)
```

The platform matters as well. On Claude Platform on AWS and on Claude Models on Google Cloud (Anthropic managed), sessions on self-hosted environments can't use memory stores at all.